Sofia coordinates training for a retail chain, and her developer is building a log of when sessions start, how long they run and who shows up. The developer needs to know where in each notification those details sit.

The event handlers in the Zoom plugin's webhook server example, in Anthropic's knowledge-work-plugins repository, read their data from `payload.object`. For `meeting.started` they take `id`, `uuid`, `topic` and `start_time`. For `meeting.ended` they take `id`, `uuid`, `topic` and `duration`, which is in minutes. For `meeting.participant_joined` they take `participant` and use its `user_name`.

```javascript
function handleMeetingStarted(payload) {
  const { id, uuid, topic, start_time } = payload.object;
  console.log(`Meeting started: ${topic} (ID: ${id})`);
}

function handleMeetingEnded(payload) {
  const { id, uuid, topic, duration } = payload.object;
  console.log(`Meeting ended: ${topic} (Duration: ${duration}min)`);
}

function handleParticipantJoined(payload) {
  const { participant } = payload.object;
  console.log(`Participant joined: ${participant.user_name}`);
}
```

Those three handlers supply the start time, length and attendee names that Sofia's log needs.